A moving company's quoting agent, built on the Claude API, looks up distances and truck availability, then writes three paragraphs walking through its estimate. The developer strips everything but the price and crew size with string matching, after the customer has already waited for all of it.

Specifying the output shape removes the narration before it is written. One way is to describe the shape in the prompt, ideally with an example of a finished quote. For an agent there is a tighter option: define a tool that Claude calls to submit its final answer, with a schema that is the output itself, here a price, a crew size and a date.

A shape can also cut content the task needs, such as a note that a piano requires extra movers. The developer validates the new shape on the eval, the agent's quality test set, before shipping.